A people-operations analyst wants to remind new hires before their invitation to the company's Anthropic organization lapses. Her first idea is to note the send date in a spreadsheet and guess the deadline.

No guessing is needed. The `BetaOrganizationInvite` object returned by the Claude API's beta Create Invite endpoint, `POST /v1/organizations/invites`, carries the dates itself as RFC 3339 datetime strings. `invited_at` tells when the invite was created, and `expires_at` tells when it expires:

```json
"invited_at": "2024-10-30T23:58:27.427722Z",
"expires_at": "2024-11-20T23:58:27.427722Z"
```

A third field, `accepted_at`, uses the same format for the moment of acceptance but can also be null. Her script can schedule reminders from `expires_at` and must handle a null `accepted_at` before parsing it as a date.